**Q: What supporting docs back the part of Brand Voice that writes the guidelines?**

Two reference files support it. In Brand Voice, the Claude Cowork plugin from Tribe AI, the `guideline-generation` skill orchestrates the step that synthesizes your brand materials into LLM-ready guidelines. Its `references/` folder contains:

```
skills/guideline-generation/references/confidence-scoring.md
skills/guideline-generation/references/guideline-template.md
```

The scoring methodology is in `confidence-scoring.md`, and the full output template is in `guideline-template.md`. Open the template file to see the output format for the guidelines, and the scoring file to see the method behind confidence scoring.